**Meeting Minutes: Model Dropdown Cleanup for the Internal Playground**

*Topic: which Claude API model IDs stay in the playground's dropdown, and how each is labeled.*

**Item 1, Mythos Preview.** Priya asked whether `claude-mythos-preview` should stay at the top of the Mythos group. The group noted that Claude Mythos Preview is deprecated, has no announced retirement date, and has been succeeded by Claude Mythos 5.2. Decision: a search for "mythos preview" will show `claude-mythos-5-2`, labeled as available to verified organizations only.

**Item 2, the 5.1 entries.** Tomás proposed deleting `claude-fable-5-1` and `claude-mythos-5-1`. Both are previous versions that are still served, so they stay. Each gets a note steering new work to its 5.2 counterpart, `claude-fable-5-2` or `claude-mythos-5-2`, with the verification limit repeated on the Mythos note.

**Item 3, one Opus 5 entry or three.** The mockup showed a single option called "Opus 5". That hides two models. Decision: list `claude-opus-5` as Opus 5, `claude-opus-5-5` as Opus 5.5 and `claude-opus-5-6` as Opus 5.6.

**Item 4, Opus 4.5.** Several saved sessions use `claude-opus-4-5`. Claude Opus 4.5 is deprecated and retires on 2027-01-22 on the Claude API, which the playground calls. Amazon Bedrock and Claude Models on Google Cloud (Google managed) keep their own schedules. Decision: show the date beside the entry and suggest `claude-opus-5-6`.

**Actions.** Priya updates the search mapping, and Tomás adds the labels and the retirement notice.